**The link is up, but nobody can use the tools**

Grace manages the claude.ai organization at an architecture firm. IT says that the private connection to the document server is running, yet the designers find nothing new in Claude.

With MCP Tunnels (private beta), which connects Claude to MCP servers in a private network, a running tunnel is followed by two steps in claude.ai.

First, an organization admin like Grace goes to **Organization Settings → Connectors → Add → Custom → Web** and enters each MCP server by its tunnel hostname, such as `docs.abcd1234.tunnel.anthropic.com`. The subdomain prefix, here `docs`, matches the route key in the configuration of the MCP Gateway, the component that forwards requests to the right server.

Second, each designer opens **Settings → Connectors** and clicks **Connect** for every MCP server that they want to use.